**Q: I leave Claude Code Remote Control sessions running for long stretches. My understanding is that an expired server credential can cost me the session. Should I still plan around that?**

Claude Code 2.1.288, released October 2, 2026, improved Remote Control's recovery from an expired server credential in two ways. Sessions stay connected while the credential is being renewed. If the renewal gives up after a server outage, the sessions are kept.

So on 2.1.288 or later, renewal of an expired server credential doesn't disconnect your Remote Control sessions, and a renewal abandoned after a server outage doesn't discard them. Run `claude --version` to check that your installed version includes this change.